The `research-agent` Docker image in the Claude Cookbook recipe "Hosting your agent" (published May 22, 2026) packages a Python research agent built on the Claude Agent SDK. Its base is `python:3.11-slim`. On top of that base, the build adds Node.js 20 from NodeSource and then installs the Claude Code CLI globally with npm, pinned to version 2.1.140. The CLI belongs in the image because the Agent SDK drives it under the hood. The relevant commands from the build are:

```bash
curl -fsSL https://deb.nodesource.com/setup_20.x | bash -
apt-get install -y --no-install-recommends nodejs
npm install -g @anthropic-ai/claude-code@2.1.140
```